`claude_proj_` and `chan_` are two prefixes that project IDs carry in reports from the Usage and Cost Analytics API on Claude Platform (beta, header `analytics-usage-cost-2026-08-24`). A project that was upgraded can be listed under both: one ID that begins with `claude_proj_` and another that begins with `chan_`. Seeing the same project in rows with these different IDs is expected and does not point to a fault in the report.